A restart notice in the Claude Desktop sidebar tells the user that an administrator installed a newer version while the app was running. Windows devices show it for MSIX package installs, but not for the .exe installer or the Microsoft Store version. Other people signed in on the same Windows device may have their tasks ended by the version switch. This behavior belongs to the Claude Desktop on 3P (third-party deployments) key `disableAutoUpdates`, and the companion key for an automatic restart if no one restarts is `installedUpdateEnforcementEnabled`.